**Comparing a Claude prompt with and without XML tags**

A with-and-without comparison checks whether XML tags, the angle-bracket labels around parts of a prompt, help on Claude Platform. Start from a prompt with at least two parts, such as instructions and a document.

1. Send it to Claude without tags and save the reply.
2. Wrap each part in a tag that says what the part is, leaving the rest unchanged.
3. Send it again with the same text filled in.

Compare the two replies for mixed-up parts, such as a summary of the wrong document. Because replies vary, a single comparison is only a start.